**`stop_reason` as the explanation attached to `session.status_idle`**

The `stop_reason` value that comes with `session.status_idle` in Claude Managed Agents tells the client why the agent stopped working. The agent may have finished its current task and be waiting for a `user.message` to continue. It may be blocked until the client sends `user.custom_tool_result` or `user.tool_confirmation`, a case reported as `stop_reason: requires_action`. Or the session may be paused because its budget cap was reached. The event type is the same in all three cases, so the client has to read the attached field.